A research lab's software lead, Ingrid, wants to see whether her data scientists accept Claude Code's notebook changes as often as its other edits. The Claude API's Claude Code Usage Report (`GET /v1/organizations/usage_report/claude_code`, response type `BetaClaudeCodeUsageReport`) breaks this down in the `tool_actions` field of each daily record. Unlike `model_breakdown`, which is an array, `tool_actions` is a map keyed by tool type:

```json
"tool_actions": {
  "edit_tool": {"accepted": 25, "rejected": 3},
  "multi_edit_tool": {"accepted": 12, "rejected": 1},
  "notebook_edit_tool": {"accepted": 5, "rejected": 2},
  "write_tool": {"accepted": 8, "rejected": 0}
}
```

This sample record has four keys: `edit_tool`, `multi_edit_tool`, `notebook_edit_tool` and `write_tool`. Ingrid looks up `notebook_edit_tool` by name for her comparison. For the overall table, her script iterates over whichever keys the map contains.